**Resuming a compacted chat from another service**

*One microservice compacts conversations and a different one continues them days later. The second never asks for summaries, so I figure it can skip the beta opt-in. Right?*

No, it needs the opt-in as well. On-demand compaction on the Claude API is a beta feature behind the header `compact-2026-09-04`, and the header has two jobs. It goes on the request that asks for the summary, and it goes on each later request whose `messages` carry the signed `compaction` block that came back. Your second service sends that block with every turn of a compacted chat, so each of those calls needs the header. In the Python SDK, both services pass it the same way to `client.beta.messages.create`:

```python
betas=["compact-2026-09-04"]
```